**Q: Worried about cost. If I send Claude Fable 5.1 a history full of Claude Fable 5.2 thinking it can't read, do I pay for those tokens? Should I filter them out myself?**

You don't pay for them, and you shouldn't filter. Keep sending the whole conversation when you switch models and when you switch back. The API drops the thinking blocks that the current model can't read, doesn't bill them, and the request succeeds.

Leaving the history intact also matters when you return. Claude Fable 5.2 runs a prefix check that returns a 400 error if an earlier message changed before a thinking block, so code should send each assistant turn back exactly as the API returned it.